**Telling Anthropic's telemetry failures apart from an OTel collector problem**

Before version 2.1.248, a failed export of Anthropic's telemetry appeared in Claude Code as `[3P telemetry] OTEL diag error`, which could look like the user's own OpenTelemetry (OTel) collector was failing. The August 27, 2026 release addressed that confusion by moving such failures to debug level and marking them `[Anthropic telemetry]`.